**Methods added to `AnthropicServiceException` in Anthropic Java SDK 3.5.0**

`AnthropicServiceException` gained six methods in version 3.5.0 of the Anthropic Java SDK (2026-11-04):

- `errorCode()`
- `errorDetails()`
- `type()`
- `apiMessage()`
- `requestId()`
- `workspaceId()`

These methods let a Java application read information about a failed API call from the exception. The release also added error details types and new error type values.